SSH hosts from the closed Claude Science desktop app have to be connected again in Claude, one server or cluster at a time. There are two methods. Remote control is the recommended one, and with it code runs in a sandbox by default. The other is connecting over SSH from the Claude desktop app with your existing key, in which case shell commands run without a sandbox.